**Q: Our MCP client opens a GET stream and tracks a session, as it did on an earlier Streamable HTTP version. Does that still apply in 2026-07-28?**

It doesn't. Revision 2026-07-28 of the Model Context Protocol (MCP) changed the behavior of the Streamable HTTP transport, and the changes included two removals that affect your design: the GET stream endpoint was removed, and protocol-level sessions were removed.

Under this revision, the server exposes one HTTP endpoint that accepts POST, and a client that wants long-lived change notifications gets them on the response stream of a `subscriptions/listen` request. Because the behavior differs from earlier versions, clients must make sure they handle backwards compatibility correctly.